Google Cloud credentials are what a Managed Agents (beta) self-hosted sandbox worker uses on Claude Models on Google Cloud (Anthropic managed). They take the place of the environment key, the credential that otherwise authorizes posting custom tool results. You write the worker yourself on this platform. For each custom tool (a tool your code runs), have the worker deliver the result as a `user.custom_tool_result` event.